A ferry operator has a booking assistant written in Java and a crew-rostering tool written in C#. A developer told to remove the manual reasoning allowance from both searches the code for `budget_tokens` and finds nothing.

Anthropic's SDKs spell the thinking-related fields differently from the Claude API names:

| API name | Java, PHP | C#, Go |
| --- | --- | --- |
| `thinking` | `thinking` | `Thinking` |
| `budget_tokens` | `budgetTokens` | `BudgetTokens` |
| `output_config.effort` | `outputConfig.effort` | `OutputConfig.Effort` |
| `max_tokens` | `maxTokens` | `MaxTokens` |

To reach adaptive thinking, where Claude determines its own amount of reasoning, the Java service drops `budgetTokens`, sets `outputConfig.effort`, and leaves room in `maxTokens` for thinking and text. The C# service does likewise with `BudgetTokens`, `OutputConfig.Effort` and `MaxTokens`, setting `Thinking` to the adaptive type. Claude 4.7 and later models answer a budget with a 400 error, while Claude 4.5 and earlier models support only budgeted extended thinking.